**I run my agent at `max` effort with a task budget. Since the budget handles pacing, can I leave `max_tokens` at something small like 4096?**

That is too low for this effort level. At `xhigh` or `max` effort, set `max_tokens` to at least 64k so that Claude has room to think and act on each request.

The three Claude Messages API settings do separate jobs. Effort controls how deeply Claude reasons about each step. The task budget (`task_budget`, beta, header `task-budgets-2026-03-13`) is an advisory token allowance for the entire agentic loop. `max_tokens` is a hard per-request cap on generated tokens, and it truncates the response with `stop_reason: "max_tokens"` when reached, however much task budget is left.